A woodworking teacher named Devon has just edited a video about dovetail joints. He has a sharp photo of the finished joint and needs a preview image for YouTube with the title across it, with every word spelled right.

The ZSky plugin, listed on the Claude marketplace, covers this case. According to its listing, ZSky can make "a YouTube thumbnail or cover with a correctly spelled headline." It works from an image the user provides, so Devon supplies his photo of the joint, and the plugin finishes it into a thumbnail carrying the headline. The same feature applies to a cover. ZSky doesn't generate the picture, which means the photo in the thumbnail is Devon's own.